**`effort` versus `max_tokens`**

`effort` and `max_tokens` both affect what Claude's thinking costs in the Claude API, but only one of them is a limit. `effort` guides how deep the thinking goes and makes no promise about a token count. `max_tokens` is a hard ceiling: it caps the total output of a request, with thinking and response text added together. A developer uses `effort` to shape reasoning depth and `max_tokens` to bound spending on a request's output.